**What exactly is a "thread" in a multiagent session?**

*I keep meeting the word while setting up Claude Managed Agents. Is it an OS thread, a chat log, or something else?*

A thread is a context-isolated event stream, and every agent in a multiagent session of Claude Managed Agents (beta) runs in one of its own. Each thread has its own:

- conversation history
- model
- system prompt
- tools
- MCP servers
- skills

The settings come from that agent's own config. A coordinator (the agent that delegates) can therefore run one model with one toolset while a subagent it calls runs a smaller model with a narrow system prompt and fewer tools. The container and filesystem sit outside the thread and are shared by all agents in the session.